**Is `read:org_audit` enough for Security posture?**

*Our Compliance Access Key has `read:org_audit` but not `read:compliance_org_data`. A teammate says the Compliance API needs both before it returns Security posture results. True?*

One of the two is sufficient. The Security posture endpoint accepts a Compliance Access Key that holds `read:compliance_org_data` or `read:org_audit`, so your key's scope qualifies.

Scope is half of the requirement. The key also has to cover the organization you are reading, meaning the one named in `/v1/compliance/organizations/{organization_id}/security_posture`.

Pass the key in the `x-api-key` header, along with the required version header:

```bash
curl --fail-with-body -sS \
  "https://api.anthropic.com/v1/compliance/organizations/91012d09-e48b-438e-a489-1bebfd8fa6f9/security_posture" \
  -H "x-api-key: $ANTHROPIC_COMPLIANCE_ACCESS_KEY" \
  -H "anthropic-version: 2026-10-21"
```